# Checklist: Creating a Folder, Datasource and Dashboard in Grafana

This checklist uses the write endpoints of the Grafana HTTP API as the grafana-api skill in Anthropic's claude-tag-plugins repository documents them. Each request goes to `${GRAFANA_URL}` with `Authorization: Bearer ${GRAFANA_TOKEN}`, and requests with a body add `Content-Type: application/json`.

- [ ] **Review existing folders.** `GET /api/folders` accepts `limit` (the page size, 1000 by default), `page`, and `parentUid` for nested folders.
- [ ] **Create the folder** with `POST /api/folders`:

```
{"uid":null,"title":"...","parentUid":"..."}
```

- [ ] **Know how to change it later.** `PUT /api/folders/{uid}` takes `{"title":"...","version":N,"overwrite":bool}`. `DELETE /api/folders/{uid}` removes the folder, and adding `forceDeleteRules=true` deletes the alert rules inside it as well.
- [ ] **Add the datasource** with `POST /api/datasources`. The body depends on the datasource `type`, and it should include `type`, `name`, `url`, `access` (`proxy` or `direct`), `jsonData` and `secureJsonData`.
- [ ] **Test the connection** with `GET /api/datasources/uid/{uid}/health`.
- [ ] **Save the dashboard** with `POST /api/dashboards/db`, naming its folder in `folderUid`:

```
{"dashboard":{...},"folderUid":"...","overwrite":bool,"message":"..."}
```

- [ ] **Read the response,** which has the fields `id`, `uid`, `url`, `status` and `version`.

The dashboard endpoint serves later updates too. An update places the dashboard's existing `uid` and its current `version` inside the `dashboard` object, and Grafana returns HTTP `412` when the version conflicts.